**What `always_ask` requires of client code**

`always_ask` pauses a tool call in Claude Managed Agents (beta) until the client confirms it, and the call's event shows `evaluated_permission` as `ask`. The policy keeps its meaning only if the client's confirmation branch makes a real decision. A branch that approves every paused call converts `always_ask` into always allow and must never be written. When the client runs unattended, the branch should deny the calls it receives. The same branch also handles calls under `auto` that paused because no determination was made.